# How to run a server-side tool loop to completion in Python

Server-side tools on the Claude Messages API can iterate many times inside one call. The call then returns `stop_reason="pause_turn"` as a checkpoint. Your client appends the content as an assistant turn and calls again until it sees `end_turn`. This shortened version of the Claude Cookbook's `sample()` function (`anthropic >= 0.111.0`) takes a `request` dict holding `model` (`claude-sonnet-5-5` in the cookbook), `max_tokens` of 64,000, `tools`, `betas`, `thinking`, `output_config` and `context_management`, and adds `messages`.

```python
def sample(client, request: dict, prompt: str, *, max_turns: int = 100) -> dict:
    messages = [{"role": "user", "content": [
        {"type": "text", "text": prompt, "cache_control": {"type": "ephemeral"}}
    ]}]
    request["messages"] = messages
    usage = {"input_tokens": 0, "output_tokens": 0, "cache_read_input_tokens": 0}
    tool_calls = 0
    for turn in range(max_turns):
        with client.beta.messages.stream(**request) as stream:
            response = stream.get_final_message()
        usage["input_tokens"] += response.usage.input_tokens
        usage["output_tokens"] += response.usage.output_tokens
        usage["cache_read_input_tokens"] += (
            getattr(response.usage, "cache_read_input_tokens", 0) or 0
        )
        tool_calls += sum(
            1 for b in response.content if getattr(b, "type", "") == "server_tool_use"
        )
        if getattr(response, "container", None) is not None:
            request["container"] = response.container.id
        messages.append({
            "role": "assistant",
            "content": [b.model_dump(exclude_none=True) for b in response.content],
        })
        if response.stop_reason == "end_turn":
            return {"turns": turn + 1, "tool_calls": tool_calls, "usage": usage}
        if response.stop_reason not in ("pause_turn", "max_tokens"):
            raise RuntimeError(f"unexpected stop_reason={response.stop_reason}")
    raise RuntimeError(f"did not finish within {max_turns} turns")
```

1. **Mark the prompt for caching.** An ephemeral `cache_control` on the user text block enables prompt caching for the entire request, which lets the server-side tool loop cache from one iteration to the next.
2. **Stream each call.** With `client.beta.messages.stream` and `get_final_message()`, the read timeout covers each event and not the whole response. The call uses the beta namespace and passes `betas`.
3. **Bound the loop.** `max_turns` defaults to 100 in this function.
4. **Keep totals.** Add up the three token counters from every response's `usage`, and count `server_tool_use` content blocks to get the number of tool calls.